`case block.type` is a compact way to route the blocks of a Claude API response in the Anthropic Ruby SDK. The `when :thinking` branch reads the reasoning through `block.thinking`, and the `when :text` branch reads the answer through `block.text`. Both labels are Symbols. This example asks Claude Opus 5.6 for a multiplication with adaptive thinking.

```ruby
message = client.messages.create(
  model: :"claude-opus-5-6",
  max_tokens: 16000,
  thinking: { type: "adaptive" },
  messages: [{ role: "user", content: "Solve: 27 * 453" }]
)

message.content.each do |block|
  case block.type
  when :thinking then puts block.thinking
  when :text then puts block.text
  end
end
```